Hugo is on call for a law office's internal tools. His alert caught a failed slide check in PowerPoint last week, yet it stayed silent when a background request in Word failed.

Both failures appear on `agent.subagent_stream` spans, which Claude for M365 sends to a custom OpenTelemetry collector (available to Claude Enterprise and direct-provider deployments). These spans cover model requests made by the visual check of a slide or document, by a PowerPoint slide worker, or by the check behind Word's `explain_edits` tool.

Hugo's alert looks for an `exception` event, and this span type gets one only when a slide's visual check or a slide worker's request fails. A failed request of another kind shows only as the `error.name` attribute, which holds the exception class name, and an error status. Alerting on the error status or on `error.name` covers the Word failure that he missed.